**Telling whether Office agents OpenTelemetry headers were touched**

An administrator who saves the same OpenTelemetry export headers for Office agents a second time still produces a record marked `"set"`, because the Claude Compliance API uses that value for every non-empty submission. A `"set"` entry therefore does not prove that the headers differ from before, and comparing them is not possible from the feed, since header values are always left out. The other values are `"cleared"` and `"unspecified"`, with null meaning the update left the headers alone. This information lives in the optional `otlp_headers_change` field of the `org_office_agents_otlp_settings_updated` activity from `GET /v1/compliance/activities`.